A payments team runs a fraud check that must clear before authorization times out. Their code reads only a verdict and a one-line reason, yet the Claude API response arrives wrapped in paragraphs of explanation. Omar, the engineer on call, had planned to trim the text after it arrives.

Trimming afterward saves no time. Claude models, Opus 5.5 among them, write output tokens one at a time, so the wait has already happened. The measure at stake is time to last token (TTLT), how long it takes to get the entire final response. Every token the model doesn't write shortens TTLT, and that includes thinking tokens.

Omar's lever is output token management: stop the extra text from being generated. He can describe the exact output shape in the prompt, or use structured outputs to constrain the reply to a JSON schema sent in `output_config.format`.